A smart-home installer's troubleshooting agent mixes long network sweeps with dozens of quick device pings. Old tool output is cleared automatically to save space, yet late in a visit nearly every ping brings a cache miss.

The sweeps are async tool calls on the Claude Messages API, answered first with `status: "running"` and completed later. Tool result clearing (`clear_tool_uses_20250919`) leaves every async call and all its results in place, even after the call has ended. Those sweep results can hold the prompt above the `input_tokens` trigger, which is the default. Each new ordinary result, such as a ping, can then make the edit clear an older one, and every clearing invalidates the prompt cache.

Setting `clear_at_least` on the edit makes clearing happen in larger batches, so the agent no longer clears after each small result.